**Do I need to switch on maps and image results for my Claude Team plan?**

I just became the admin for our company's Claude Team plan. People want to see maps and pictures in their answers. Is there a setting I have to find first?

**Answer:** No setup is needed. On Claude Team plans, maps and image search results come enabled by default. Both belong to Claude's visual and interactive content. Keep in mind that while these features are active, some data is shared with third-party services: Google Maps powers maps and weather content, and Bing Image Search powers image results. The default is different on Enterprise plans, where both features start off and an Owner or Primary Owner has to enable them.